A self-written CLAUDE.md and skill, a subagent for review, a hook that blocks a bad push, and one ticket carried from first read to a reviewed pull request are the outcomes Anthropic lists for a 90-minute session. Anthropic adds that attendees also leave knowing the first thing to run on their own repo straight afterward, with a clear path to Level 2. The session is "Claude Code, Level 1: From Ticket to Pull Request".